**Q: I saved the resumption token when my app shut down last night. Is that string all I need to continue this morning?**

The token alone isn't enough. To continue a paused turn later with Resumable Messages, the Claude API beta behind the `resumption-2026-10-08` header, you send the request again with the earlier output, so you need four things:

* The request itself
* The complete blocks received so far
* The latest `container` ID, if a response returned one
* The last resumption token

An overnight gap can work, because a token expires after 24 hours. Save any incomplete text as well. You don't send `incomplete_content` items back when you resume with a token, but that text is worth having in case you must continue the turn without one.